Whether a stopped attempt hurts a model's average depends on the set of tasks being averaged. Counted over all 50 research tasks, any refusal or stop is entered as 0, and the single answered attempt without a complete grade retains the partial mark it received. Counted over 44, only tasks that every setting answered and the judge fully graded are included. Claude Opus 5.5 at `medium` effort shows the effect, with 54.6% on 50 and 59.6% on 44. Those are the two bases Anthropic reports for DeepResearch Bench II.